**Troubleshooting `SummaryIndexedVectorDB`**

`SummaryIndexedVectorDB` is the Python vector store used for summary-indexed retrieval in the Claude Cookbook guide to Retrieval Augmented Generation (RAG), published July 2, 2024. It holds Voyage AI embeddings of document chunks and persists them in a pickle file at `./data/{name}/summary_indexed_vector_db.pkl`.

**Symptom: `ValueError: No data loaded in the vector database.`**
The `search` method raises this error when the object has no embeddings. Call `load_data(data_file)` on the instance before searching.

**Symptom: `ValueError: Vector database file not found. Use load_data to create a new database.`**
This message comes from `load_db()` when the pickle file is missing. Follow its advice and call `load_data`, which builds the embeddings and saves the file.

**Symptom: a search returns fewer than `k` results, or none.**
This is expected behavior. The signature is `search(query, k=3, similarity_threshold=0.75)`. Chunks are scored with `np.dot(self.embeddings, query_embedding)` and visited from the highest score down, and a chunk is kept only if its score is at least the threshold. The value `k` is an upper limit on the list of dicts returned, each with `metadata` and `similarity` keys. Passing a lower `similarity_threshold` admits more chunks.

**Symptom: edits to the data file have no effect.**
The method `load_data` is written to skip repeated embedding work:

```python
if self.embeddings and self.metadata:
    print("Vector database is already loaded. Skipping data loading.")
    return
if os.path.exists(self.db_path):
    print("Loading vector database from disk.")
    self.load_db()
    return
```

Either early return happens before the data file is opened. The printed message shows which one fired. To embed changed data, create a new instance and make sure that no pickle file exists at its path, for example by removing the old file or giving the database a different name.